A clean diff can be empty evidence. If the later of two Claude API requests carried no `thinking` blocks, preserved thinking (the conversation check on Claude Opus 5.5 and other supporting models) had nothing to examine, whatever the verdict says. This commonly happens at the first pair of any conversation, and in a harness that removes thinking before sending. The Python script `prefix_diff.py` exposes the situation through one output line, `replayed thinking blocks in the later request: N`, where an N of 0 marks a pair that proves nothing.